`cost-optimize` and `latency-optimize` are sibling workflows in the claude-api skill, and the binding constraint of a Claude API project decides between them. `cost-optimize` applies when spend is the problem, and `latency-optimize` applies when response time is. The distinction matters because several cost levers add latency, batch processing above all, along with re-running failures at higher effort. If both constraints are present, seconds are reported beside dollars.